Samir, a pharmacology postdoc, would never report an assay from a single well. Yet he ran his five test tasks through Claude once, counted four passes and wrote the number down as settled.

Claude doesn't give exactly the same answer twice, so one run of a benchmark, a repeatable set of tasks for measuring an AI, is like a single measurement. It needs a replicate. Lesson 38 of the Claude Academy course AI Fluency for Scientists (beta), titled "Run it twice", covers this in 3 minutes. The exercise has Samir run his benchmark two times, in two new chats with the same prompt, and see how much the result varies when nothing has changed. That variation is what he needs to know before he trusts his count of four.